**Worked example: replaying a 1M-window agent run against a 200K limit**

A recorded token trajectory can show how an agent would fare on a smaller context window without running it again. The Claude Cookbook's context engineering notebook (March 20, 2026) did this for a baseline research agent on the Claude API that used no context management.

The baseline ran on a model with a 1M-token window and ended at 335,279 tokens. In the Python below, `baseline.token_trajectory` is the notebook's list of (turn, context tokens) pairs from that run.

```python
cross_turn = next((t for t, tok in baseline.token_trajectory if tok > 200_000), None)
if cross_turn is not None:
    clipped_traj = [(t, tok) for t, tok in baseline.token_trajectory if t < cross_turn]
    last_turn = clipped_traj[-1][0]
    last_ctx = clipped_traj[-1][1]
```

The threshold is 200,000 because earlier Claude models cap there, and on them the API rejects the next request once context exceeds the limit. `cross_turn` marks that rejected request, and `clipped_traj` holds the turns that would have succeeded.

| Measure at the cutoff | Result |
|---|---|
| Turns completed | 3 |
| Last successful context | 168,242 tokens |
| File reads attempted | 8 |
| Notes taken | 2 |

On a 200K model the agent would have stopped there, mid-task and unable to continue.

The unclipped 1M run met no rejection, but it carries a different risk called context rot, the loss of recall accuracy as a window fills. The first document, read on turn 1, remained in context to the end, buried under all later reads. Recall of its details degrades at that depth, and the final synthesis depends on it.

Compaction (summarizing the conversation), tool-result clearing (dropping old re-fetchable results) and memory (external notes) keep the working set small enough that neither outcome occurs.